Six skills shown in a Claude marketplace listing each match a RingCentral task. Recapping a recent call falls to `call-recap`, and emailing the other party afterward falls to `call-followup-email`. Finding a colleague uses `colleague-lookup`, while a brief of recent communications comes from `communications-brief`. Faxes are handled by `fax-inbox` and Team Chat Adaptive Cards by `manage-adaptive-cards`. All six are among the skills included in the RingCentral plugin for Claude.